API tracing, the Claude Platform feature that exports OpenTelemetry spans for your requests, picked up three new span sources over two days in December 2026:

- December 15: `anthropic.chat.completions.create`, for requests to the OpenAI-compatible endpoint, `POST /v1/chat/completions`.
- December 15: an MCP client span, for each request or notification the API sent to your MCP servers.
- December 16: `anthropic.model_request`, for each call the advisor tool made to its model, with the advisor's model and token usage.